Every JWT-SVID (the short-lived identity JWT from Idira Secure Workload Access, SWA) that a workload exchanges for an Anthropic access token should name one recipient only. If a second service appears among its audiences, that service could present the token to Anthropic. The recipient to request is `https://api.anthropic.com`. On the Workload Identity Federation rule, the matching field is `audience`, and leaving it out is not a way around the check: the rule goes on looking for the Anthropic value.